**Archiving a deployment with AWS credentials**

A team that authenticates with AWS credentials can archive a deployment (a configured agent instance in the Claude Managed Agents beta) by signing the POST with SigV4 for `aws-external-anthropic` in its region. The workspace ID is supplied as a header.

```bash
curl https://aws-external-anthropic.$AWS_REGION.api.aws/v1/deployments/$DEPLOYMENT_ID/archive \
    -X POST \
    -H 'anthropic-version: 2026-10-21' \
    -H 'anthropic-beta: managed-agents-2026-04-01' \
    --aws-sigv4 "aws:amz:$AWS_REGION:aws-external-anthropic" \
    --user "$AWS_ACCESS_KEY_ID:$AWS_SECRET_ACCESS_KEY" \
    -H "x-amz-security-token: $AWS_SESSION_TOKEN" \
    -H "anthropic-workspace-id: $ANTHROPIC_AWS_WORKSPACE_ID"
```

That is the Claude Platform on AWS form of the Archive Deployment call.